List Plugin Versions (`GET /v1/organizations/plugins/{plugin_id}/versions`) returns `data`, an array of PluginVersion objects, together with `next_page`. A sample version has `type` set to `"plugin_version"` and an `id` prefixed `pluginver_`. Its other fields are `plugin_id`, `display_name`, `description`, `manifest_version` (for example `"1.2.0"`), `release_notes`, `reach` (for example `"contained"`), `created_at`, `created_by`, `components` and `content_scan`. The endpoint belongs to the Claude Plugins API, which only Claude Enterprise organizations without HIPAA readiness enabled can use.